**Q: I'm short on time on payday. Can Claude give me one summary of all the timesheet problems and let me approve them in one go?**

The payroll-prep skill in Anthropic's small-business plugin is written against that approach. It tells Claude not to bury anomaly flags in a summary: each flag, such as a missing punch or an overtime spike, is attached to the person it affects. It also tells Claude not to batch the review, and sets the rule as one decision per person per issue. A third instruction is not to skip the comparison with the prior pay period, since the skill calls a large move with no explanation "the most useful warning available." Any move over 10% against the prior period gets explained.